A product owner for a booking platform is tired of waiting for someone to notice that an old component needs replacing and then write a business case. She asks what the best case could look like. The top of the example maturity model in Anthropic's code modernization playbook, the Optimized level, describes it. There, AI agents proactively scan systems and generate modernization proposals that include ROI (return on investment) analysis. Claude reads legacy code, understands its intent, and automatically creates cloud-native microservices with full test coverage. Optimized is the fourth level, after Ad hoc, Planned and Systematic, and the playbook presents the model as an example in which each level builds on the previous one. For her, the difference is that the proposal and its ROI analysis come from the agents' scanning.